"Thirty percent cheaper than what, and for which endpoints?" The question from a grocery-delivery company's CTO stops a meeting about its substitution-suggestion feature, because the Claude API savings memo opened straight on recommendations.

A cost-optimization report starts one step earlier, with its assumptions. The first section states the scope, the quality bar, the baseline, the platform, and the pages fetched along with their dates. The token profile, which shows where the cost sits, comes next.

These two sections, together with the chosen levers (the cost changes selected) and the measured expectation each one carries, make up the first deliverable: the cost profile and plan. It also records levers deliberately skipped and why. The second deliverable is the set of changes. Had the memo followed this layout, the CTO would have found the baseline and scope in its first lines.